# Which Plan Includes What: A Reference for Selected Claude Features

Several Claude features depend on the plan, and some depend on a setting that an admin or Owner controls. The table covers four kinds of artifact (work products that open beside the chat) and two ways of searching.

| Feature | What it does | Availability |
|---|---|---|
| Claude Sheets | Spreadsheet with formulas, edited jointly by you, your team and Claude | Beta, paid plans |
| Claude Whiteboards | Shared board for mapping out ideas with your team and Claude | Beta, paid plans |
| Claude Data | Dashboard of your data; every chart shows when its data was last refreshed | Paid plans |
| Claude Motion | Animated explainer, chart or product walkthrough, downloadable as MP4 | Beta, Team and Enterprise plans |
| Research | Runs many searches and returns one cited brief | Paid plans |
| Web search | Lets Claude search the web | On by default for Free, Pro, Max and Ultra; off by default for Team and Enterprise |

## Notes

**Enterprise artifacts.** On an Enterprise plan, an organization Owner decides which artifact kinds are on. Artifacts can be shared with your team and found again in the sidebar's Artifacts tab. You can ask Claude to change any of them, or edit a design, deck, doc, sheet, board or dashboard directly.

**Web search on Team and Enterprise.** An admin can turn it on. When an answer should rest only on your documents, switch web search off. If your + menu shows no toggle for it, tell Claude in the prompt not to search.

**Research.** This option sits in the + menu and takes minutes to finish, which makes it a fit for big questions and not for quick ones.